Sign in with Claude apps go through a review by Anthropic before everyone can use them, and that review has no set duration. Two cases let a developer skip both domain verification and review: the organization has invoiced billing, or the app is limited to the developer's own organization. Either condition is enough. The feature is in beta.